Wealth management firms whose advisors want to use Claude for Financial Advisors were the audience for an Anthropic session set for 9:00 AM PT on October 20, 2026. Anthropic planned it as a webinar on security and compliance and gave it the title "Claude for Financial Advisors: Your Cowork Security and Compliance Questions, Answered."